**Which `auth:` mode for Simulator runs and device runs?**

*Our team develops mostly in the Simulator and tests on iPhones before release. We have a client ID. How should we wire up credentials?*

Use two modes. Claude for Foundation Models, the beta Swift package for the OS 27 Foundation Models framework, takes the client ID of your Claude Console app integration through `.appAttest(clientID:)`. App Attest needs a physical device, though: neither the Simulator nor hardware lacking a Secure Enclave can perform it.

```swift
// On a device
ClaudeLanguageModel(name: .sonnet5, auth: .appAttest(clientID: "clid_..."))

// In the Simulator
ClaudeLanguageModel(name: .sonnet5, auth: .apiKey("YOUR_API_KEY"))
```

The Simulator key should be a Developer API key scoped to one workspace. Keep it out of release builds, because anyone can extract a key from a shipped app.